# Run log: one organization across a week of Security posture checks

This log follows a daily job that compares stored Claude Compliance API attestation activities with the Security posture endpoint's current results. Controls A, B and C stand for three security controls.

**Monday.** The endpoint returns a 200 for the first time. The job saves its `evaluated_at` as the organization's first run. A second linked organization returns 404, as it does on every run because the endpoint does not serve it, so it is not read.

**Tuesday.** Control A's `attested_at` equals its newest `renewed` activity's `created_at`, but `state` is `review_due`. The verdict is Expected: the attestation is not in effect, and the team acts once without waiting for an activity.

Control B has a new `attested` activity with `completed`, created after Monday's first run. This is the first run to compare it, and the response shows a `null` `attestation` and `status` `failed` with a `current_value`. The Security posture page may be showing a failing check as Passed, so the job flags it immediately.

Control C gets an ordinary Look into verdict. Nobody acts yet.

**Wednesday.** Calls meet 429 responses and still fail after paced retries. The organization is not read, and the failure is not a change. The wait on control C neither advances nor restarts.

**Thursday.** A 200 shows control C's mismatch again. This is the next run that read the organization, so the job acts. Had the mismatch been a missing stored activity, the placeholder rules would have governed it instead. Control A is still `review_due`, which needs no second action.

**Friday.** Control A returns to `in_force`. That resets it: a later `review_due`, `check_passing`, or `setting_changed` calls for action again.